**Q: I look after tooling for our dev team, and every new AI tool seems to bring its own plugin and login process. How much rollout work does Claude Agent in JetBrains IDEs involve?**

Anthropic's case study on JetBrains describes Claude Agent as having "no deployment overhead." It names three things a team is spared: separate plugins to install, authentication flows, and standalone tools to manage. All AI assistance appears in a single chat interface via JetBrains AI Assistant, which the case study says streamlines workflows. Claude Agent, a coding agent built on Anthropic's Claude Agent SDK, is also included in the JetBrains AI subscription at no extra cost, so it adds no further subscription.